To take an application from Java 8 to 17, Spring Boot 2 to 3, or .NET Framework to .NET 8 without rewriting it, the code-modernization plugin for Claude Code changes only what the newer version breaks and leaves the rest of the code in place. A catalog of the breaking changes this particular code runs into drives the work. A single pilot unit is done first so its lessons can be recorded, and the remaining work proceeds in batches. Running one test suite on both the old and new versions serves as proof. The command is `modernize-uplift <name> [source-version] [target-version]`.